**Q: I figured that when Claude uses my Mac it hijacks the mouse and I have to sit on my hands. True?**

On macOS 15 or later, that's not the default. Computer use, in beta for Pro, Max, and Ultra plans in the Claude Desktop app, runs in background windows on those macOS versions, so you can carry on using your Mac while Claude works. It leaves your pointer and keyboard alone, and if you're in the middle of typing it generally waits. Some tasks do need the full screen. The first time that happens in each session, Claude asks for your permission before it takes over. Background operation is the default setting, and you can switch to "Full control" if you'd prefer Claude to take over the screen.